Fatima, a QA lead, saw a notice in a scripted Claude Code run saying that her session could outgrow its size cap. She opened an interactive session with the same configuration to investigate, saw nothing on screen, and nearly concluded the problem had gone away.

The notice is the "200K limit isn't enforced" warning, which appears when `CLAUDE_CODE_DISABLE_1M_CONTEXT=1` is set but nothing caps the session at or below 200K. Where it lands depends on how Claude Code runs. In non-interactive mode with text output, it prints on stderr. In an interactive session, a background session, or with `--output-format json` or `stream-json`, it goes to the debug log.

To read it, Fatima starts Claude Code with `--debug` and opens `~/.claude/debug/<session-id>.txt`. A teammate on an older install may see it directly: before v2.1.305, an interactive session printed the warning on stderr at startup.